Periodic reminder nudges are short messages added to a long computer use session. Anthropic's May 13, 2026 guide, which covers Opus 4.6, Sonnet 4.6, Haiku 4.5 and Claude Opus 4.7, reported that on long sessions the executor model (the one running the agent loop) can forget which tools are available or which it should prefer. Two patterns helped in Anthropic's testing: a batch reminder and an advisor reminder. The guide lists them among experimental techniques that show promise but aren't yet blanket recommendations.